Marketing has asked Tobias, the workspace admin, to let the team query HubSpot from their Slack channel. He hesitates, picturing a loosely worded message that reassigns owners or edits hundreds of contacts, and has been running the lookups by hand instead.

In Claude Tag, the HubSpot connection is created with read scopes, meaning permissions to view data. Prompts in the channel pull CRM records and don't change them. As an admin, Tobias can add the connection to the channel, and marketers can then ask questions such as:

```text
@Claude which leads from last month's webinar campaign still have no owner, and how long has each been waiting?
```

Claude posts the list of unowned leads in the thread, and the records in HubSpot stay as they were. The team should treat these prompts as lookups: they show which leads need an owner, and they don't assign one.